**Q: Should my Agent Skill evals only cover the normal, expected requests?**

No. Include at least one edge-case prompt, meaning a prompt that tests a boundary condition. Evals (structured tests of a skill's output) are meant to show whether a skill works in edge cases as well as typical ones, and ordinary requests alone can't tell you that.

Three kinds of boundary condition are worth considering:

- a malformed input
- an unusual request
- a case where the skill's own instructions might be ambiguous

Any one of these meets the minimum. Even the recommended starting set of 2-3 test cases should reserve at least one slot for this kind of prompt.